A quiet month in the Compliance API Activity Feed says something about people and nothing about machines. During that month, Anthropic's classifiers and other automated safety systems may have processed the organization's content as usual, since that work is part of normal operation and produces no access record. What the silence does establish is that no human at Anthropic viewed the covered content. This follows from how Access Transparency defines its `anthropic_access` event, which is reserved for human access.